Gareth, a construction project coordinator, asked Claude in Slack to gather the open items from a channel, group them by owner and draft a summary. Forty seconds have passed without a reply, and he is about to post the request again because he thinks it has hung.

He should wait. When Claude Tag, which is Claude working in a Slack workspace, picks up a task, a working indicator appears at the bottom of the thread. A multi-step task also gets a checklist that Claude updates as it works, so Gareth can follow progress there. A quiet thread under the indicator means Claude is working, not stuck, and long tasks can take a minute or more before the first reply. When the work is done, Claude posts the result in the same thread.